**The outgoing user message as the place for new context**

The outgoing user message, the one an application is about to send, carries two kinds of additions in a Claude conversation with preserved thinking. Words that the user types while a tool loop is running are added to it. A changed value, such as the date or the current branch, gets its own text block in it, positioned after any tool results. Earlier content stays untouched, so earlier thinking stays valid.

```json
{
  "role": "user",
  "content": [
    { "type": "text", "text": "Environment update: the current branch is now release-2." },
    { "type": "text", "text": "Run the tests again." }
  ]
}
```